# How to put a second MCP server behind a working tunnel

Assume that an MCP tunnel on Claude Platform (research preview, Claude API) already exposes one private Model Context Protocol (MCP) server at `docs.<your-tunnel-domain>`, and that a ticketing server should now be reachable too.

**1. Give the server its own hostname.** Every exposed MCP server has a hostname under the tunnel domain, so the new one might be `tickets.<your-tunnel-domain>`. The proxy, Anthropic's routing component running in your network, looks at the hostname of each request to decide which upstream server gets it. Calls addressed to the `docs` name keep going to the documentation server.

**2. Protect it with OAuth.** The OAuth layer lives on each MCP server, so the ticketing server needs its own. Its job is to stop unauthorized use of tools by traffic that is already authenticated to the tunnel. The tunnel's outer mTLS and inner TLS layers guard against other threats and work independently of it.

**3. Hand the hostname to Claude.** For Claude Managed Agents, attach `tickets.<your-tunnel-domain>` to the agent in the Claude Console. For direct Messages API calls, pass the hostname through the MCP connector. The beta header for the feature is `mcp-client-2026-11-21`.

**4. Check the model.** The model that calls the new server must be one that MCP tunnels support:

- 5-series: `claude-fable-5`, `claude-fable-5-1`, `claude-fable-5-2`, `claude-mythos-5`, `claude-mythos-5-1`, `claude-mythos-5-2`, `claude-opus-5`, `claude-opus-5-5`, `claude-opus-5-6`, `claude-sonnet-5`, `claude-sonnet-5-5`, `claude-sonnet-5-6`, `claude-haiku-5-5`
- 4-series: `claude-opus-4-5-20251101`, `claude-opus-4-6`, `claude-opus-4-7`, `claude-opus-4-8`, `claude-sonnet-4-6`, `claude-haiku-4-5-20251001`
- also supported: `claude-mythos-preview`